**I already have the 10-K, so I'd like to build the financial model before the company research in Anthropic's initiating-coverage skill. I think the order of those two doesn't matter. Is that right?**

Yes. In the execution order of the initiating-coverage skill (equity-research plugin, anthropics/financial-services repository), Task 1, Company Research, and Task 2, Financial Modeling, are both independent, and either can come first. Strict dependencies begin after that. Task 3, Valuation Analysis, needs Task 2's output. The execution order lists Task 4, Chart Generation, as needing the outputs of Tasks 2 and 3, although the skill's task-selection table gives its prerequisites as Tasks 1, 2 and 3 plus external data. Task 5, Report Assembly, needs the outputs of every earlier task. Tasks 3-5 must verify their inputs before proceeding.